**Q: I noticed a `caller` field on browser tool calls in the Claude beta Messages API. That identifies the end user or API key that made the request, right?**

No. The `caller` field describes who invoked that particular tool call, and the reference defines two possibilities: the model directly, or a server tool acting on the model's behalf. Its type is `BetaToolUseCaller`. It appears on the browser toolset's tool use blocks, the objects with `type: "tool_use"` and `toolset_name: "browser"`, such as `BetaBrowserNavigateToolUseBlock` and `BetaBrowserReadConsoleToolUseBlock`. Because `caller` is optional, code that reads these blocks should cope with a block that doesn't carry it.